**Lists like resources get overwritten when I update a Managed Agents deployment, so I figure metadata does too. How do I drop one key without losing the others?**

Metadata works differently. In the Claude API's beta Update Deployment endpoint, `POST /v1/deployments/{deployment_id}`, the `metadata` parameter is a patch. Setting a key to a string upserts it, which means it is created or overwritten, and setting a key to null deletes it:

```json
{"metadata": {"team": "ops", "old_label": null}}
```

That body upserts `team` and deletes `old_label`. Omitting the `metadata` field preserves everything stored. A deployment's stored metadata is limited to 16 keys, each key up to 64 characters long, with values of up to 512 characters.